**Q: What comes with the MegaScenes Vocal Remover plugin?**

Two components, both shown under "What's included" on the plugin's page in the Claude marketplace. One is Megascenes Vocal Remover, which connects to megascenes.com. The other is named `vocal-remover`. Its description says to use it whenever a person asks for the vocals to be removed from a song, a karaoke or instrumental version, an a cappella, or a song split into stems, and says that it delivers the result as a finished file. The plugin as a whole, made by MegaScenes, works on songs from the user's MegaScenes library.